**400 errors after an account-wide switch**

Some calls from a recruiting platform's Claude integration on Amazon Bedrock began failing with a 400 error. The failing calls name no linked project. The day before, an engineer had enabled customer-controlled storage for the entire AWS account, reasoning that one setting was simpler than many.

That setting is Enterprise Frontier Safeguards (EFS), and on a platform that offers it to end customers it belongs only on the projects of eligible ones. Each end customer must be isolated in their own Bedrock project, and the platform attests to each one's eligibility separately. Enabling EFS across the account or the AWS Organization defeats the isolation, and it can make requests that don't name a linked project fail with a 400 error. The intended state is EFS off for the account and on per eligible project.